**Is the advisor's token cap shared across all its calls?**

*If I put `"max_tokens": 2000` in the advisor tool entry and the advisor is consulted three times, do those calls split the 2,000?*

They don't. In the Claude API's advisor tool (beta), the `max_tokens` field inside the tool definition applies to each advisor call, so every consultation is bounded at 2,000 tokens:

```json
{"type": "advisor_20260301", "name": "advisor", "model": "claude-opus-5-5", "max_tokens": 2000}
```

That number covers the advisor's total output, its thinking as well as its text, so allow for both when choosing a value. The server also adds a remaining-tokens budget block to the advisor's prompt, which lets the advisor shape its output toward the cap. To limit how many calls happen in a request, use the separate `max_uses` field.